To limit a Claude Code plugin to your own team, list it in a private git repository that your teammates can clone. The ability to clone decides who can install, so making the repository private keeps the plugin catalog inside it private too. That catalog is your own marketplace, the `.claude-plugin/marketplace.json` file that names your plugin and says where to fetch it.